A recipe developer at a meal-kit company pasted the wrong ingredient list into a Slack thread with Claude. Her administrator, Noor, deleted Claude's stored record of the thread, but the next time someone mentioned Claude there, the wrong list was back in the transcript.

The order of steps caused this. Deleting a Claude Tag session, the stored record of Claude's Slack work, through the Compliance API leaves messages and files in Slack. When someone mentions Claude in the thread, Claude starts a new session that reads the thread again, including Claude's own earlier replies. To keep a message out of the new transcript, Noor deletes the message in Slack first. She still deletes the session too, because removing a Slack message doesn't remove it from a transcript that already includes it. Session deletion needs the Enterprise plan with the Compliance API enabled, and the endpoint is in beta.